Marcus runs training for junior developers at a consultancy. He had begun writing his own test questions to check whether trainees had absorbed what they studied about Claude on Amazon Bedrock, and he wanted something that marks the point of finishing.

The Claude Academy course "Claude with Amazon Bedrock" already includes both. It has 8 quizzes. Seven of them each match one subject: working with the API, prompt evaluations, prompt engineering, tool use, Retrieval Augmented Generation, features of Claude and the Model Context Protocol. The eighth is a final assessment quiz. The course also has a completion badge.

Marcus can ask trainees to take each subject quiz at the end of its part, beginning with Quiz 1 on working with the API, and then to sit the final assessment quiz.